**Where the "default" permission mode went**

Someone looking for the "default" permission mode in Claude Code's CLI, `--help` text, VS Code or JetBrains would have found it under a different label starting with version 2.1.200, released July 3, 2026. The value `default` continued to be accepted, and that release also accepted `--permission-mode manual` and `"defaultMode": "manual"`. The mode's new name was "Manual".